Two students at a hackathon compare problems. Owen types a command and his bot stays silent. Aisha's server logs her commands, yet the bot's outgoing messages never arrive in chat. The troubleshooting table of the Zoom plugin's chatbot setup example, in Anthropic's knowledge-work-plugins repository, treats these as separate cases for a Zoom Team Chat bot.

When the bot doesn't respond, the advice is to check that ngrok is running and that the URL is correct. ngrok is the tool that exposes the local server during testing, started with `ngrok http 4000`, and its HTTPS address plus `/webhook` is the Bot Endpoint URL in Zoom Marketplace. Owen looks at both.

When messages aren't sending, the advice is to verify that the Bot JID and Account ID are correct. The example's `.env` file stores them as `ZOOM_BOT_JID` and `ZOOM_ACCOUNT_ID`, so Aisha checks those two values.